`inferenceModels`, `defaultModelEffort`, and `alwaysStartWithDefaultModel` work together in this Claude Desktop on third-party (3P) configuration:

```json
{
  "inferenceModels": [
    { "name": "claude-sonnet-5", "maxEffort": "high" },
    { "name": "claude-opus-5", "maxEffort": "high" }
  ],
  "defaultModelEffort": "medium",
  "alwaysStartWithDefaultModel": true
}
```

The picker offers Claude Sonnet 5 and Claude Opus 5. Claude Sonnet 5 is the default because it's listed first, and it starts at medium effort. `maxEffort` caps each model at high effort, and every new conversation and session begins from those defaults. A macOS profile or the Windows registry needs these values encoded rather than written as plain JSON.